**Printing spans locally without a tracing backend**

*No collector on my laptop. Can I just dump the OpenTelemetry spans from Anthropic Java SDK calls to the terminal?*

Yes. Build a tracer provider whose exporter is `LoggingSpanExporter`, which prints each span to the console. The exporter is wrapped in a `SimpleSpanProcessor`, and the processor is added to the provider's builder:

```java
var tracerProvider = SdkTracerProvider.builder()
    .addSpanProcessor(SimpleSpanProcessor.create(LoggingSpanExporter.create()))
    .build();
```

Building the provider is the first half of the job. Register it before the first Claude API call that should be traced, for example by passing it to `setTracerProvider(tracerProvider)` on `OpenTelemetrySdk.builder()` and finishing with `buildAndRegisterGlobal()`. Call `tracerProvider.close()` after your calls are finished.